Sending a Python request on behalf of an end customer takes four ingredients when the platform uses Enterprise Frontier Safeguards (EFS, beta) on Claude Models on Google Cloud (Google managed): the SDK's Google Cloud support, the platform's project ID, an endpoint region that has a saved bucket, and the customer's user profile ID. A platform that saved a bucket for `us` would use that region. The client class that takes the project and region is `AnthropicVertex`.

```python
from anthropic import AnthropicVertex

client = AnthropicVertex(project_id="my-project", region="us")

message = client.messages.create(
    model="claude-fable-5-2",
    max_tokens=256,
    messages=[{"role": "user", "content": "Hello"}],
    user_profile_id="uprof_011CZkZCu8hGbp5mYRQgUmz9",
)
print(message)
```